Daniel merges small fixes into his MCP (Model Context Protocol) server's repository several times a day. He wants a new listing to go out only when he marks a release such as v1.0.0, not on each ordinary commit.

The example GitHub Actions workflows for publishing to the MCP Registry (currently in preview) already behave this way. They trigger on pushed version tags, matched by the pattern `v*`, and the publish job runs on the `ubuntu-latest` runner:

```yaml
on:
  push:
    tags: ["v*"] # Triggers on version tags like v1.0.0

jobs:
  publish:
    runs-on: ubuntu-latest
```

Daniel puts this in `.github/workflows/publish-mcp.yml`. The workflow starts when he pushes a tag beginning with `v`, such as `v1.0.0`.